**We want to answer their demand with a demand of our own. Does `demand-received` send that to `/matter-intake`?**

It goes to a different skill. In the litigation-legal plugin of Anthropic's claude-for-legal repository, `/matter-intake` is the handoff for creating a matter. When you choose to counter-respond with an outbound demand, the `demand-received` skill tells Claude to hand off to `/demand-intake` instead.

Three things travel with that handoff: the counterparty, the context from the triage of the inbound letter, and the desired outcome as the response. As with every route in the skill's Step 7 (Hand off), Claude takes it based on the triage recommendation and the user's confirmation.